`anthropic_beta_memory_store` is a data source in the Anthropic Terraform provider, which is in public beta and whose only official source address is `anthropics/anthropic`. The data source retrieves an existing memory store, a named container for agent memories. It has a single required argument, `memory_store_id`, a string holding the store's ID in the form `memstore_...`.

```hcl
data "anthropic_beta_memory_store" "example" {
  memory_store_id = "memstore_..."
}
```